**Skills by legal specialty**

Skills, the files of instructions, scripts and resources that Claude loads dynamically when relevant to a task, can be matched to areas of legal practice. Anthropic's December 8, 2025 article on its legal team says that different skills serve different specialties and names four: employment, commercial, privacy and corporate. It gives two examples of what a single skill can do: teach Claude to write like an employment lawyer, or teach it to format memos the way a product lawyer would.